**Case bucket is selected, yet no Safety Case files can arrive. What's the missing prerequisite?** *A colleague says our Enterprise Frontier Safeguards setup on Claude Platform is only half done, and I don't see why.*

Check whether the workspace has a safety data bucket. The Case bucket receives readable Safety Cases and Transcripts, but Safety Case files are delivered only for a workspace that also has a safety data bucket, selected in the Claude Console under **Sealed Safety Data storage**. That second bucket holds Sealed Safety Data, which your team can't read. Timing matters too: on Claude Platform, you get Safety Case files only for messages sent after the workspace starts using its safety data bucket, so earlier messages produce none. Enterprise Frontier Safeguards is a beta feature.